Two identical text messages woke the on-call engineer at a museum-ticketing company, both about the same failing storage bucket. She suspects a bug in her receiver.

The receiver may be fine. With organization webhooks (beta on the Claude API), where Anthropic sends events about your organization to a URL you register, an endpoint might get one event more than once. The copies share the same event `id`, and that value also appears in the `webhook-id` header.

Deduplicate on this ID. Keep a record of the IDs already processed, and skip the alert when an incoming ID is on the list. Comparing event types isn't a substitute: a missed `external_storage.recovered` can put two separate `external_storage.failed` events in a row. A skipped duplicate should still get a `2xx` response within 5 seconds.